Browsing storage folders by hand, an engineer at a vintage-watch appraisal service hunts for a copy of a flagged conversation that she couldn't fetch. She is guessing at file names, and a field exists that would spare her that.

When the Safety Cases API can't read a flagged message and the workspace has a Case bucket, look for the message's Transcript in that bucket. The Safety Case file gives its location in `transcripts[].object_key`. With that file parsed into a Python dictionary named `case_file`:

```python
for transcript in case_file["transcripts"]:
    print(transcript["object_key"])
```

This route applies only to a workspace that has a Case bucket, and a Transcript may not exist. If there is none, she uses her own logs. Whichever she relies on, she must respond to the Safety Case within its 7 days.